When a user of Claude Desktop on third-party inference signs in to a Google Workspace MCP server such as Gmail or Drive, yet the server rejects Claude's requests, one cause is a missing option on the organization's OAuth client. The option has to be selected on older clients as well as new ones. An admin finds it in the Google Cloud console under **Google Auth Platform > Clients**, labeled **Use this client for an AI-powered agent**.